**The `language` setting and voice dictation**

The `language` setting in Claude Code controls Claude's response language, and voice dictation uses the same setting to decide which language to transcribe. If the setting is empty, dictation defaults to English. The Claude Code VS Code extension adds one step: when `language` is empty there, dictation uses VS Code's `accessibility.voice.speechLanguage` setting before it defaults to English.